# Runbook: a Rust model inventory that looks too short

**Situation.** A job built on the Anthropic Rust SDK (beta) prints the available Claude models, then asks Claude to summarize them. The printed list seems incomplete.

**Check 1: is the code reading past the first page?** `client.models().list(ModelListParams::new())` yields one page only. Reading everything takes `auto_pager()`, which pulls in later pages on demand:

```rust
let mut models = client.models().list(ModelListParams::new()).auto_pager();
while let Some(model) = models.try_next().await? {
    println!("{}", model.id);
}
```

**Check 2: what traffic is the SDK sending?** Its logs go through the `tracing` crate. Install a subscriber, for example by calling `tracing_subscriber::fmt::init()`, then rerun with `RUST_LOG=anthropic=debug`. Each request and response appears in the output.

**Check 3: what status does each request get?** Middleware is your own code wrapped around every request that a client makes. Build it from an async closure that forwards the request with `next.run()` and hands the response back:

```rust
let log = middleware::from_fn(async |request, next| {
    let response = next.run(request).await?;
    println!("{}", response.status());
    Ok(response)
});
let client = ClientBuilder::from_env().middleware(log).build()?;
```

**Check 4: what came back on the summary call?** For one call, `with_response()` returns status, headers and body together, and `into_body()` gets you back to the message:

```rust
let response = client.messages().create(params).with_response().await?;
println!("{} {:?}", response.status(), response.headers());
println!("{}", response.into_body().text());
```

**Afterward.** For lasting visibility, turn on the `opentelemetry-0_33` Cargo feature and register an OpenTelemetry tracer provider in the application. The SDK then emits a span to that provider for every request.